**Exercises: preserved thinking when models and tools change**

Background: on the Claude API, a replayed `thinking` block faces a model check (whether the current model reads blocks from the producing model) and a prefix check (whether the earlier conversation is unchanged).

**Exercise 1.** An outage handler sends a conversation to an older model that cannot read its earlier thinking. An engineer searches the response for a `pattern` and a header and finds neither. What happened, and which code is the likely origin?

*Answer.* The model check produced `model_binding_mismatch`, which has no `pattern` and no header. Downgrades, cheaper-model routes and fallbacks all lead to it. Look at router or fallback code and at any place that chooses a model ID per turn.

**Exercise 2.** The team asks how to resolve Exercise 1. List the options.

*Answer.* There are two, and both are routing decisions: keep the conversation on the model that produced the thinking, or accept that the older model answers without the newer model's reasoning.

**Exercise 3.** Models A and B each have a `system` prompt that has not changed in months. B prefix-checks A's blocks. An offline diff of two requests reports no problem. Is the harness safe?

*Answer.* No. A separate prompt or tool set per model breaks preserved thinking when one model prefix-checks another's blocks, however stable each prompt is. In this setup a diff can also pass a pair that the API rejects, or flag one that it accepts, so confirm against the API.

**Exercise 4.** An MCP connector tool list differs between two requests. For which of Claude Fable 5.1, Claude Fable 5.2 and Claude Opus 5.5 thinking blocks is this an edit?

*Answer.* Only Claude Fable 5.2.